**Q: I'm new to tool use. Every Messages API response has some text in it, doesn't it? My code crashes on Claude Opus 5.6 after my "message the user" tool runs.**

Some responses have none. Claude Opus 5.6 can give its answer through a tool, and a tool that messages the user is a typical case. When you then send back the tool result, the model's response to it might not contain a `text` block at all.

Code that assumes the block is present can fail at that point, even though the API request succeeded. Check that a `text` block exists before reading it, and handle the case where it's absent. In your setup, the answer already went to the user through the tool.